An application security engineer at an insurance firm suspects that her static scanner misses real flaws, and she is also tired of alerts that turn out to be nothing. Anthropic's vulnerability detection offering targets both complaints. It is available in Claude Security and as the open-source Vulnerability detection agent.

According to Anthropic's cybersecurity page, Claude reads source code the way a researcher does. It reasons about reachability, meaning whether the flawed code can actually be reached, and exploitability, meaning whether the flaw can be used in an attack. Anthropic says this catches vulnerabilities that static tools often miss. For the false alarms, a separate triage pass re-verifies every finding. Anthropic's claim is that this pass helps reduce false positives, not that it eliminates them.